Host filtering is the one kind of setting that both web tools in Claude Managed Agents share: `web_search` and `web_fetch` each accept `allowed_domains` or `blocked_domains`, and the Console's agent form has controls for them. The other two settings are specific to one tool. Capping fetched text is a `web_fetch` matter, handled by `max_content_tokens`. Giving an approximate location is a `web_search` matter, handled by `user_location`. In the Console, that pair is entered in the agent's Raw view.